**I'm on a connector's page in Claude and a friend told me to click "Connect to Claude", but mine says "Add". Also it's asking for a region. Did I do something wrong?**

Nothing is wrong. A connector's page in the Claude Connectors directory shows either **Connect to Claude** or **Add**, and you select whichever one appears to start the connection.

The region question is expected too. Some connectors first ask for details such as a server URL or the region your account is hosted in. Enter what is requested and continue, and Claude then takes you to sign in if the connector uses sign-in. On a Team or Enterprise plan, members see a connect button only after an Owner has added the connector for the organization.